To set speed, effort or inference geography alongside the model choice for an agent in the Claude Managed Agents beta, send an object instead of a plain model ID. That object holds `id` and optionally `speed`, `effort` and `inference_geo`. When only the model needs naming, a string like `"claude-opus-5-6"` is enough. Both forms fill the same mandatory CreateAgent field, `model`, shown here as an object with the optional members left out:

```json
{ "name": "Researcher", "model": { "id": "claude-opus-5-6" } }
```